**The Anrok plugin for Claude: an overview**

Anrok is one of the plugins listed in the Claude marketplace, at claude.com/marketplace/plugins/anrok. Its listing sums up its purpose in a single line, "Read and update Anrok tax data", and carries an "Add to Claude" link. That one line names two kinds of work, reading records and changing them, and the plugin covers both.

On the reading side, connecting the plugin gives Claude access to six kinds of Anrok data: transactions, filings, nexus status, customers, exemption certificates and product mappings.

On the updating side, the listing names four actions that Claude can take through the plugin. It can create a transaction, add a customer, upload a certificate, or map a new product to the right tax category.

The plugin does this work through tools, which are named operations that Claude can call. Transactions show how reading and updating sit side by side, since transactions appear both among the readable data and among the actions. Four tools in the Anrok plugin deal with them:

- `create_or_update_transaction`
- `get_transaction`
- `get_transaction_summary`
- `estimate_transaction_tax`

The first of these carries both verbs in its name, so creating a transaction and updating one share a single tool. Two others begin with `get_`, one named for a transaction and one for a transaction summary. The fourth, `estimate_transaction_tax`, is the only tool among the plugin's 24 whose name begins with `estimate_`.